**Q: How far back does effort support go? Some of our services still pin Claude 4 models.**

Five Claude 4 model IDs accept the effort parameter, which controls token spending on a response: `claude-opus-4-8`, `claude-opus-4-7`, `claude-opus-4-6`, `claude-sonnet-4-6` and `claude-opus-4-5-20251101`. The other supported IDs, by family:

- Fable: `claude-fable-5`, `claude-fable-5-1`, `claude-fable-5-2`
- Mythos: `claude-mythos-preview`, `claude-mythos-5`, `claude-mythos-5-1`, `claude-mythos-5-2`
- Opus: `claude-opus-5`, `claude-opus-5-5`, `claude-opus-5-6`
- Sonnet: `claude-sonnet-5`, `claude-sonnet-5-5`, `claude-sonnet-5-6`
- Haiku: `claude-haiku-5-5`

Accepting the parameter doesn't mean accepting every level. `xhigh` needs a Claude 4.7 or later model, while `max` is also available on Claude Mythos Preview, Claude Opus 4.6 and Claude Sonnet 4.6.